# Specification: a request builder for Claude models with preserved thinking

**Scope.** The component assembles Claude API requests for multi-turn conversations on Claude Fable 5.1 and 5.2, Claude Mythos 5.1 and 5.2, Claude Opus 5.5 and 5.6, Claude Sonnet 5.5 and 5.6, and Claude Haiku 5.5. On these models, altering the system prompt, the tools, or an earlier message can invalidate the thinking that follows. Such a request fails the prefix check and can be answered with a 400 error.

**R1. Growth at the end only.** Sent content is left as it was. Updates are appended and remain in later requests.

**R2. One-time construction.** `system` and the first message are built once and reused unchanged.

**R3. Context values.** A new date, file, or similar value becomes its own text block in the outgoing user message, positioned after any tool results. It is emitted only when the value differs from the last one stated, and it is not removed afterward.

```json
{
  "role": "user",
  "content": [
    { "type": "text", "text": "Environment update: the open file is now invoices.csv." },
    { "type": "text", "text": "Total the second column." }
  ]
}
```

**R4. Persistence.** Anything the builder inserts into a message is saved with that message. If only the user's own words were saved, the following request would place different content ahead of the same thinking.

**R5. Mid-loop input.** Text that the user types while a tool loop is running joins the user message.

**R6. Assistant turns.** Each response's `content` array is replayed whole and in order. A thinking block with empty text is complete, since its `signature` carries the reasoning in encrypted form, and it must be kept. A turn containing a `fallback` block follows its own rule.

**Known hazards.** Serializers, filters, and stream parsers can violate R6.